**Q: What gets extracted from a call transcript when Common Room's call-prep skill logs a meeting, and can I verify it?**

You can, because the call-prep skill in the Common Room plugin attaches a quote or timestamp to each item it pulls out. It extracts the meeting type, each attendee's role, product feedback and feature requests, objections, commitments with their owners and dates, and the next meeting if one was booked. One condition applies to roles: the skill records an attendee's role only when the transcript, recording or notes it is working from actually show it.